A logistics company runs separate Claude workspaces for route planning and customer support. Its engineer built a Google Cloud Storage bucket, saw the setup check succeed, and assumed both workspaces now stored data in it.

A passing check only makes the bucket usable. In Enterprise Frontier Safeguards (EFS), a beta on Claude Platform, customer-owned storage keeps a workspace's Sealed Safety Data in a bucket in your own cloud account, and it is turned on one workspace at a time.

The order is fixed. First, the bucket passes **Test setup** in the Claude Console, or is activated through the Admin API. Then the engineer selects the bucket in the Console, or attaches it through the Admin API, for the route planning workspace, and repeats that step for the support workspace.